**Building and sizing an evaluation dataset**

An evaluation dataset, the set of sample inputs used to test a prompt for Claude, can come from either of two places: you can assemble it by hand, or you can generate it using Claude. Its size varies with the project. Real-world evaluations might include tens, hundreds or even thousands of different records, while the introductory example in Claude Academy's Claude with Amazon Bedrock course starts with just three questions.